**`input_examples` ranks second to the description**

`input_examples` supplies schema-validated sample inputs in a Claude API tool definition. It is optional, and clear descriptions remain the priority. Consider it when a tool has complex inputs, nested objects or format-sensitive parameters. Every object in the array must be valid under the tool's `input_schema`. For a tool whose schema requires a `location` string and allows `unit` to be `celsius` or `fahrenheit`, the field could read:

```json
"input_examples": [
  {"location": "San Francisco, CA", "unit": "fahrenheit"},
  {"location": "Austin, TX"}
]
```